**What has to be in place before the stack starts on a new host**

Starting containers is the last thing you do when another Docker Compose machine joins a Claude Enterprise MCP tunnel. Network preparation comes at the beginning: the Docker Compose prerequisites cover the machine's IP allowlist entry and its outbound connections. Next you create the deployment directory with its `.env` file, bring over the files of the host that was set up first, lock down the TLS files, and save a connect token. Only then does `docker compose up -d` run, completing the steps for adding a host.